# From token budgets to effort levels

Older Claude models let a developer cap reasoning with `budget_tokens`. On those models the parameter has one arithmetic constraint: it must be smaller than `max_tokens`. A request with both set to 8000 fails with a 400, and so does one whose budget is the larger number.

A later group of models drops the parameter. Opus 4.7, Opus 4.8, Claude Opus 5, Claude Opus 5.5, Claude Opus 5.6, Claude Sonnet 5.6 and Fable 5/5.1/5.2 answer `budget_tokens` with a 400, and the replacement is adaptive thinking, written `thinking: {type: "adaptive"}`. The same models refuse the sampling parameters `temperature`, `top_p` and `top_k`; the remedy there is to delete them from the request.

For Claude Opus 5.5, Claude Opus 5.6 and Claude Sonnet 5.6, the dial for depth is `output_config.effort`, whose default is `medium`. The `thinking` parameter can be left out. Sending `thinking: {type: "disabled"}` or `budget_tokens` to these three models yields the 400 `"thinking.type.disabled" is not supported for this model`.

```json
{
  "model": "claude-opus-5-5",
  "max_tokens": 4096,
  "output_config": {"effort": "high"},
  "messages": [{"role": "user", "content": "Plan a database index for this query."}]
}
```

Claude Haiku 5.5 follows the same direction, which matters for code written for Haiku 4.5. A budget there gives way to `thinking: {type: "adaptive"}` together with `output_config.effort`, and non-default sampling values must be removed. Haiku 5.5 also rejects assistant prefill, the practice of ending `messages` with a partly written assistant turn. The array should finish on a user turn, with structured outputs controlling the format.